`lemleads_search`, `get_lemleads_filters` and `push_leads_to_contacts` are the lead-related tools in the lemlist plugin's Claude marketplace listing. The first two contain the term "lemleads" in their names, and the third contains "leads". They sit in a list of ten tools on a page that gives searching leads as one of the plugin's uses.